A startup founder employs an engineer who holds a maintainer role in the Model Context Protocol (MCP) project. The engineer has accepted a job elsewhere, and the founder assumes the company can name a replacement for "its seat."

MCP's governance model, as set out in SEP-932 (a Specification Enhancement Proposal created on 2025-07-08), did not work that way. It tied membership explicitly to individuals rather than companies, so under that design the role belongs to the engineer.

SEP-932 gave three reasons. Decisions should prioritize protocol integrity over corporate interests. No single organization should be able to capture the project. Continuity should be maintained when individuals change employers, which is the founder's exact case. SEP-932 is Final and is preserved as a historical record of the accepted design, so changes made after finalization are not shown in it.